**I already have hooks and a rule on the Read tool. Can I use those to keep Claude Duet for Mac from reading certain files or controlling apps?**

Neither approach fits. Using hooks to restrict computer use or folders in Claude Duet for Mac isn't supported. Rules written for other tools, Read included, don't apply to either feature, so your Read rule has no effect on the folders Claude searches and reads or on computer use, the beta feature where Claude sees, clicks, and types in allowed apps. On Team and Enterprise plans, the organization's Computer use setting for Claude Desktop governs both apps and folders in Claude Duet, and it's off by default.